# Reference: matching a file's trust level to a message role

A Claude API application often loads files into a conversation. The right place for a file's text depends on who controls it and on one question: would the user expect Claude to trust it? This applies to models with preserved thinking, such as Claude Haiku 5.5 and Claude Opus 5.6, where new content is appended and earlier content stays as sent.

| Kind of text | Where it can go |
|---|---|
| Instruction file that only the operator controls | A system message, loaded once, with each updated version appended |
| File the user expects Claude to follow | A user message |
| File or stored memory the user wouldn't expect Claude to trust | Only a `tool_result` block, starting with the first version |

**System messages.** On a model that accepts them, a `role: "system"` message carries a new instruction while the top-level system prompt stays fixed. Claude treats the message as coming from the operator, the party that runs the application:

```json
{ "role": "system", "content": "House style v2: write commit messages in the imperative." }
```

**Untrusted text.** A `CLAUDE.md` or `AGENTS.md` that other people can edit is a route for indirect prompt injection. Its text stays out of system messages and out of the text of user messages. New conversations also keep it out of `system`.

**Delivery.** Two methods work when such a file is loaded or changes. The application can tell Claude to read it with a tool, leaving the text itself out. It can also write the tool call: after the next user message, it appends an `assistant` message with a `tool_use` block, followed by a `user` message whose `tool_result` block holds the file's text.